**The Share button in Claude Docs**

Claude Docs lets you share and edit a document with your team directly in Claude, and its Share button is how colleagues get in. Suppose Claude has written a review of a counterparty's NDA as a doc. You click Share and give edit access to the people who should read it, such as the deal owner. Until you take that step, other people can't open the doc.